Converting a response into a request message takes four steps in C# when the developer manages history in the Claude API's tool runner (beta). Collect the `Json` of every content block into an array, serialize it with `JsonSerializer.SerializeToElement`, wrap the element in a `BetaMessageContentParam`, and assign that to `Content` on a `BetaAssistantMessageParam`. Below, `message` is the response yielded by the loop and `toolResult` is a result block built earlier.

```csharp
var blocks = message.Content.Select(block => block.Json).ToArray();

runner.PushMessages(
    new BetaAssistantMessageParam
    {
        Content = new BetaMessageContentParam(JsonSerializer.SerializeToElement(blocks)),
    },
    new BetaUserMessageParam { Content = new List<BetaContentBlockParam> { toolResult } }
);
```